A bootcamp student named Wen asked Claude Code to set her commit name in a new repository. Claude ran this command, and the write failed although the repository was her working directory:

```bash
git config user.name "Your Name"
```

Wen had Bash sandboxing on, the Claude Code feature that limits where Claude's shell commands can write files. A sandboxed command's writes to some configuration files can fail even inside the working directories, and this command writes to `.git/config`, which is one of them. Others include `.claude` settings files, `.mcp.json`, `.git/hooks`, `.zshrc`, `.vscode`, `.idea`, and most of `~/.claude`.

The fix is to edit these configuration files yourself, outside Claude Code. Wen opens a separate terminal, runs the same `git config` command there with her own name, and returns to the session.